State is kept for every Claude Managed Agents (beta) session, and a transcript remains until you delete it. Apart from self-hosted Managed Agents under Legacy ZDR, the feature is not eligible for zero data retention (ZDR). Once a session is deleted, any client with an active event stream sees that stream end, and nothing more is emitted after the `session.deleted` event.